Java visibility does not always match the parameters that a tool should offer. With the Anthropic Java SDK, which builds a tool's parameter JSON schema from a Java class, a non-`public` field or getter method can be brought into the schema by marking it `@JsonProperty`. For the reverse need, keeping a `public` field or getter method out of the schema, the marker is `@JsonIgnore`.

```java
static class FindBook {

    @JsonIgnore
    public int callCount;

    @JsonProperty
    String title;
}
```

The schema for `FindBook` includes the package-private `title` and omits the public `callCount`.